**Force-enabled plugins in Claude Code**

A force-enabled plugin is one that an administrator turns on for an organization through Claude Code managed settings. Force-enabling is one of the plugin controls that managed settings enforce, alongside marketplace allowlists and blocklists. It also interacts with the hook restriction: when an administrator limits hooks (shell commands that run at points in Claude Code's lifecycle), hooks from force-enabled plugins remain permitted along with those from managed settings.